**Q: I'm new to Node and maintaining someone else's MCP server. Where is the compiled code supposed to go, and which file starts everything?**

Compiled code goes in the dist/ directory, and dist/index.js is the main entry point. Those expectations come from the project configuration part of the quality checklist in the mcp-builder skill's Node/TypeScript MCP server guide, found in the anthropics/skills repository. The build script has to produce working JavaScript in dist/, and package.json must list every dependency the server needs. The guide says to always build before running, using these commands:

```bash
npm run build
npm start
```

This guide covers v1 of the TypeScript SDK (`@modelcontextprotocol/sdk`) and is for projects that already depend on it.